**Q: I assumed `/check-access` in the Zscaler plugin for Claude tests against ZPA policies, since ZPA is the one with "access" rules for apps. Is that how it works?**

No, `/check-access` works with ZIA policies. ZIA is Zscaler's internet access product and ZPA is its private access product. The Claude marketplace listing describes the command this way: "Check whether a user or group can access a specific URL via ZIA policies." The subject of the check can therefore be a single user or a group, and the target is a specific URL. For ZPA, the Zscaler plugin lists a different command, `/create-access-rule`, which creates a ZPA access policy rule.